**Under what circumstances would I edit the tool runner's messages myself instead of letting the Claude SDK do it?**

Three situations call for it: retrying a turn by discarding the response and resending, injecting a follow-up message, and building the tool result yourself. Doing any of these is called taking over message history.

Otherwise the beta tool runner manages conversation state on its own. After each tool-call turn, it appends the assistant message and any tool results to its history. You take over by modifying the runner's messages from inside the loop body, and the method depends on the SDK: Python uses `append_messages()`, while TypeScript uses `setMessagesParams()` or `pushMessages()`. For an iteration you take over, the runner skips its automatic append, and keeping the conversation valid becomes your job.